**Q: Can I configure SSO for Claude now and verify our domain later? Also, another division of our company has its own Claude setup and wants to verify the same domain.**

The order can't be reversed: domain verification must be finished before you can configure single sign-on (SSO) for Claude or Claude Console. Verification happens at the level of the parent organization, the entity that stores SSO settings shared among linked organizations. That has a consequence for your other division. After a domain has been verified under one parent organization, no other parent organization can claim it. Organizations that need the same domain can share its verification by being linked to the same parent organization.